**What is KitScout on the Claude Marketplace? Is it a code generator?**

Its listing describes it differently. KitScout is a plugin listed on the Claude Marketplace at claude.com/marketplace/plugins/kitscout, and its focus is the stage before anything gets built. According to the listing, when a user is about to make something new, KitScout does research first and weighs every possible route, and one of those routes is not building at all. The listing also says that it limits its questions to what the user alone knows. Its tagline is "Let AI look beyond the question."